**Keeping one MCP tool behind approval despite a wildcard (TypeScript Agent SDK)**

An app may pre-approve a whole in-process MCP server through `allowedTools` and still want its `canUseTool` callback consulted for one tool. In the options below, `canUseTool` receives `mcp__records__delete_record` despite the wildcard. A session in `auto` mode needs one more step, because its classifier could approve the call: define the tool with `{ annotations: { destructiveHint: true } }` in `tool()`. The setting that overrides the wildcard is `permission_policy: "always_ask"`, which requires TypeScript Agent SDK v0.3.301 and Claude Code v2.1.301 or later.

```typescript
// records comes from createSdkMcpServer()
mcpServers: {
  records: {
    ...records,
    tools: [{ name: "delete_record", permission_policy: "always_ask" as const }]
  }
},
allowedTools: ["mcp__records__*"]
```